The reconnect procedure for an existing Claude Managed Agents session (beta) has three ordered steps:

1. Open a new event stream.
2. List the session's full event history and put its event IDs into a set of seen IDs.
3. Tail the live stream, skipping any event that the history list already returned.

Done in this order, the procedure misses no events. A session with async tools needs one more action: answer the calls in the history that still wait for your answer.